`ca-certificates` is the package to install on Ubuntu or Debian when TLS errors block a Claude Code install, because it updates the system CA certificates:

```bash
sudo apt-get update && sudo apt-get install ca-certificates
```

On macOS the approach differs. The system curl there uses the Keychain trust store, so updating macOS itself is what updates the root certificates. This is one of several possible fixes for a failed TLS handshake.